Claude Duet, Anthropic's proactive agent, runs a separate automated check alongside important actions. The check assesses whether an action matches the user's intent. It is built on the auto mode classifier from Claude Code, which Anthropic extended for Claude Duet, and it sits outside the model. Anthropic cautions that text hidden in a page can try to sway the check, and for that reason treats it as one safeguard among several.